A release engineer named Hana has a shell script that writes a prompt file and hands it to the Claude Code CLI. The top of the file is a fixed checklist, the bottom names today's build, and she wants the two cached separately.

With `--system-prompt` or `--system-prompt-file` the prompt is one string, so a marker line does the dividing. She adds a line containing only `__SYSTEM_PROMPT_DYNAMIC_BOUNDARY__`:

```text
Check each release against the team checklist.
__SYSTEM_PROMPT_DYNAMIC_BOUNDARY__
Today's build targets the staging branch.
```

Claude Code splits at the first such line into a static block and a per-request block, then removes that line. This requires Claude Code v2.1.275 or later. Splitting needs v2.1.334 or later outside the Claude API and Claude Platform on AWS, or with pre-release capabilities off. If Hana moves to the TypeScript Agent SDK, the array form of `systemPrompt` is preferred, since it carries the boundary without a marker line.